Get Chat Project Usage leaves out any project with no chat activity in the range from `starting_date` (Java and PHP: `startingDate`; C# and Go: `StartingDate`) to `ending_date` (Java and PHP: `endingDate`; C# and Go: `EndingDate`). That can leave a `claude_proj_` ID from Claude Platform's beta Usage and Cost Analytics API without a name. If the project had chat activity outside the range, a wider range can return the name. The range can start as early as January 1, 2026.